`its "<key>" is not valid` and `it is not a JSON object` are the two errors that can fill the parentheses of Claude Code's `does not load (...)` warning about a settings file. The first means the quoted setting holds a value Claude Code doesn't accept. If several values fail, the text names the first setting and counts the rest, as in `its "permissions" and 1 other value are not valid`. The second means the top level of the file isn't a JSON object, as with a file whose top level is an array.